Background checks and ratings from real customers are the two assurances offered about the tradespeople in one UK network that Claude can search. Both are said to apply to every tradesperson in the network, not to a subset. The claim comes from the marketplace listing of the Checkatrade plugin, which connects Claude to that network of plumbers, electricians, builders and other trades.